**Q: My CLAUDE.md is in decent shape now. What else does Anthropic suggest for getting better results out of Claude Code?**

Beyond configuring CLAUDE.md, the file that gives Claude persistent project context, Anthropic's guide of November 25, 2025 recommends three more techniques.

The first is keeping context fresh by running `/clear` between distinct tasks, which resets the context window. The second is using subagents for distinct phases of work. A subagent maintains isolated context, so earlier tasks do not interfere with new analysis. The third is creating custom slash commands, which store repetitive prompts as markdown files in the `.claude/commands/` directory so that the same wording does not have to be remembered and retyped each time.